`/imessage:access set <key> <value>` changes a configuration key in the Claude Code iMessage plugin. The keys are `textChunkLimit`, `chunkMode` and `mentionPatterns`. `textChunkLimit` is the threshold at which text is split and defaults to 10000; iMessage has no length cap, so the splitting is for readability. `chunkMode` picks the strategy: `length` cuts exactly at the limit, while `newline` prefers paragraph boundaries.

```
/imessage:access set textChunkLimit 5000
```